**Replacement paths for the credential named in `credential_already_exists`**

When `credential_already_exists` (`409`) comes back from the Claude Tag API (beta; Claude Enterprise only) and your credential should take the existing one's place, compare the two types.

- **Same type:** update the existing credential with your secret and settings, passing `null` for every optional field you don't use.
- **Different type:** delete the existing credential and resend your request. The deletion can't be undone, and the resend can still fail with another error.

The existing ID is in `error.details.credential_id`. Read that credential first, since it might hold someone else's secret, which you can't restore.